**A status digest that arrives by itself**

A team may want to see where things stand, which decisions were made, or which items are blocked or waiting, and want that delivered every day or every week. Claude can produce such a digest, summary or list on a fixed schedule and post it to the channel with no fresh request. In Claude Tag, this is the weekly or daily report, one of the types of routine (scheduled recurring work) that Claude can run.